**My skill has a big batch of near-identical scripts. My understanding is that testing a few of them is enough. True?**

That's right, as long as they really are similar and the tests are real runs. The skill-creator skill in Anthropic's financial-services repository says scripts added to a skill must be tested by actually running them, to make sure there are no bugs and that the output matches what is expected. When a skill contains many similar scripts, only a representative sample needs to be tested. Skill-creator frames this as a balance between confidence that all of them work and time to completion.